**Using a gcloud token to test a telemetry destination**

The command `gcloud auth application-default print-access-token` supplies the credential for testing a telemetry destination through a Google Cloud project. Its output goes into the `Authorization` header of a curl POST with no body:

```bash
curl https://claude.googleapis.com/v1/projects/$ANTHROPIC_GOOGLE_CLOUD_PROJECT/locations/global/claudeOrganization/invoke/v1/organizations/telemetry_destinations/$DESTINATION_ID/test \
    -X POST \
    -H 'Content-Length: 0' \
    -H 'anthropic-version: 2026-10-21' \
    -H "Authorization: Bearer $(gcloud auth application-default print-access-token)"
```

This is the Google Cloud (Anthropic managed) version of Test a Telemetry Destination, a beta organization endpoint in the Claude API.